**Setting up Claude CMEK from a brand-new Google Cloud project with no key rings. What do I run first, and how do I print the key's full path at the end?**

With no key ring to reuse, start by creating one to hold the customer-managed encryption key (CMEK). Anyone who already has a key ring to reuse skips this command.

```bash
gcloud kms keyrings create <your-keyring-name> \
  --project=<your-project-id> \
  --location=<region>
```

After the Cloud KMS key exists and Anthropic's service account has access to it, this prints the key's full resource name:

```bash
gcloud kms keys describe <your-key-name> \
  --project=<your-project-id> \
  --location=<region> \
  --keyring=<your-keyring-name> \
  --format="value(name)"
```

Whoever adds the key in Claude needs that output.